Enterprise Frontier Safeguards affects how you end zero data retention (ZDR) for an end customer on Claude Platform. Ending ZDR means that you stop sending that end customer's requests with ZDR. The eligibility mark on their user profile is a separate matter: remove it only if the end customer doesn't also have Enterprise Frontier Safeguards through you. If they do have it through you, the mark stays in place.